The working folder in Claude Cowork is the folder Cowork is pointed at: it reads inputs from there and writes output back. For exec variance slides, drag three things into one folder: the variance workbook, last quarter's deck and the list of known one-timers (non-recurring items). An example is `FY26-Close / Board-prep / March`, holding `variance-mar-2026.xlsx`, `Q4-board-finance.pptx` and `known-one-timers.md`. The finished .pptx is written to the same folder.